# Briefing: two warnings in the skill-creator schemas reference

Anthropic's claude-plugins-official GitHub repository contains the skill-creator skill, whose file `references/schemas.md` defines the JSON that the skill uses. Two of its warnings concern data that can be lost or displayed wrongly.

## Timing values that cannot be recovered

Wall clock timing for a run is stored in `timing.json`, found at `<run-dir>/timing.json`. The file has three general fields (`total_tokens`, `duration_ms`, `total_duration_seconds`), three for the executor agent (`executor_start`, `executor_end`, `executor_duration_seconds`) and three for the grader agent (`grader_start`, `grader_end`, `grader_duration_seconds`).

The first two values come from the task notification issued when a subagent task completes. The reference instructs that they be saved immediately, because nothing else persists `total_tokens` and `duration_ms` and there is no way to retrieve them afterward.

## Field names that the viewer matches literally

The second warning applies to `benchmark.json`, the output of Benchmark mode. The skill's viewer looks for the exact field names in the schema, and two deviations are called out as causing empty or zero values on display:

- writing `config` where the schema has `configuration`;
- putting `pass_rate` at the top level of a run when it should be nested under that run's `result` object.

The value of `configuration` is restricted too. Only `"with_skill"` and `"without_skill"` are allowed, as the viewer relies on that precise string to group runs and assign their colors.

For anyone generating `benchmark.json` manually, the reference's instruction is to always consult the schema.